# Troubleshooting: usage reaches the collector without a tag

**Applies to:** usage tags (beta) in Claude Desktop on 3P, the labels that administrators define in `usageTags` and users fill in so that cost can be attributed.

**Symptom:** some exported usage has no tag attribute, such as `claude.project.client`.

**Check the app version first.** Tags need Claude Desktop 18.57950.1 or later. Tagging chats, sessions, and scheduled tasks needs 19.28495.1 or later, as do tags on Code sessions over SSH or in WSL and the `header` field. Older versions ignore `chatsAndSessions` and `header`.

**Don't read `required` as a guarantee.** When `chatsAndSessions` is `required`, a first message waits until the tag has a value, and creating a scheduled task waits too. Gaps remain. A scheduled task that already exists, for example, doesn't ask, so its usage can arrive untagged.

**For a Code session, look at where it ran.**

- A session on the user's computer picks up project tags in its telemetry when its folder belongs to one project that has tags. If that project is archived, it contributes nothing.
- A session over SSH or in WSL carries only its own tags and never takes them from a project.
- A session whose folder belongs to two projects depends on the version. Claude Desktop 20.12914.0 or later applies the tags of the project whose folder is nearest, and applies neither project's tags when both projects have the same folder. Earlier versions apply neither project's tags whenever two projects are involved.

If the user is on a version before 20.12914.0 and works in a folder covered by two projects, updating fixes the gap unless the two projects share the same folder.